At the start of term, a school librarian has a batch of new books to enter in her Zite catalogue, many shelf locations to correct, and a pile of withdrawn titles to remove. She hopes to avoid handling every entry singly.

The Zite plugin for Claude, listed in the Claude marketplace, has five tools for writing records. Three are named for a single record: `create_record`, `update_record` and `delete_record`. Two are bulk tools: `bulk_create_records` and `bulk_update_records`.

For the new books, the matching name is `bulk_create_records`, and for the shelf corrections it is `bulk_update_records`. The withdrawn titles are different, because the Zite plugin's tool list has no bulk delete tool. The only listed tool named for removing records is `delete_record`, so two of her three jobs have a bulk counterpart and the removals do not.